Setup comes before code when you add a Claude login to a product. You register an OAuth app (your sign-in app), and platform.claude.com then has an identifier for you to copy, which looks like `clid_01ABcDeFgHiJkLmNoPqRsTuV`. That identifier is the client ID. In Sign in with Claude, which is a Claude Platform Beta Service whose parameters can change, your back end sends it under the parameter name `client_id`. The sample shown here is only an example, so substitute the ID of the app you registered.